**Q: One of my Claude API calls from Python came back wrong and I want to report it to Anthropic. Is there some ID for the call I can give them?**

Yes. Each response object in the Anthropic Python SDK carries a `_request_id` property, which the SDK fills in from the `request-id` HTTP header of that response. Log it, and include it when you report a failure to Anthropic.

```python
import anthropic

client = anthropic.Anthropic()
message = client.messages.create(
    model="claude-opus-5-6",
    max_tokens=1024,
    messages=[{"role": "user", "content": "Hello"}],
)
print(message._request_id)
```

The value looks like `req_018EeWyXxfu5pfWkrYcMdjWG`. You don't have to change how you call `messages.create()` to get it, because the property is already on the object you receive.